# Troubleshooting: empty space in the Claude Code chat panel in VS Code

The Claude Code extension for VS Code shows conversations in a chat panel. Missing content there has three different causes, and each has its own response.

**The whole panel opens empty.** Update the extension to v2.1.309 or later. Then open the Command Palette (`Cmd+Shift+P` on Mac, `Ctrl+Shift+P` on Windows/Linux) and run **Developer: Reload Window**. A notice reading `Claude Code couldn’t load` may appear after the reload. If it does, try the steps that the notice lists.

**Only the messages of a resumed conversation are missing.** A past conversation that you resume, or one that returns after a reload, can stay blank while its Claude Code process starts. Roughly a second in, the empty area shows `Waiting for your plugins…` or `Starting Claude Code…`. Waiting is the fix. The messages show up when the process is ready, and if startup is slow they show up after 20 seconds.

**The panel freezes or says `Something went wrong` while a conversation loads.** Run **Developer: Reload Window**. From extension version 2.1.301 onward, a conversation that fails to load twice is replaced by a new chat.

**If the panel still won't load** after the update and the reload, collect a log and report it:

1. Run **Claude Code: Show Logs** from the Command Palette.
2. Copy the log.
3. Delete anything private from the copy, because the tracker is public.
4. File the issue at https://github.com/anthropics/claude-code/issues.